**Proving a script belongs to its Claude Code session when the process can't be checked**

Three situations leave Claude Code unable to confirm from process evidence that an inbox socket post came from the session's own child: macOS after the poster has exited, a container running Claude Code as process ID 1, and native Windows. Linux, WSL 2 included, can otherwise confirm it even for a finished child. In those three cases the child identifies itself by starting its connection with an auth line, and on native Windows nothing else counts:

```json
{"type":"auth","token":"<token>"}
```

Here `<token>` is the session's exported `CLAUDE_CODE_MESSAGING_TOKEN`.